The organization role in Claude Enterprise is assigned once per member: every member of a Claude Enterprise organization holds one. Primary owner, organization owner, and user are examples of these roles. A Claude Enterprise organization is the kind used for Claude apps such as claude.ai, and it is managed from Organization settings at claude.ai/admin-settings.